**Publishing set to "Open" in a Claude organization**

**Publishing** is the setting that lets users add skills and plugins to the organization library on Claude Team and Enterprise plans. With the value "Open," anything a user publishes goes directly into that library. Nobody reviews it, and it is available to everyone in the organization. An organization that wants an owner to check each skill and plugin first should choose "Requires review" instead.